**"Replaced by organization's server"**

In Claude Desktop on 3P, the label "Replaced by organization's server" appears on a user's local MCP server. It means the user's server has the same name as, or a similar name to, a managed MCP server, which is a connector that the organization deployed to the device. Claude Desktop doesn't start the user's server in that situation. To run both, the user renames their own server in the file that **Edit config** opens.